"How do the Canadian and Singaporean privacy laws differ?" a regional sales director asks her company's product counsel before a planning call. The counsel wants a short, accurate answer.

Anthropic's legal plugin includes a compliance-check skill whose reference table covers both countries. It describes PIPEDA, Canada's federal law, as a consent-based framework under the oversight of the OPC, and notes that it is being modernized. For Singapore it lists the PDPA, with three differentiators: a Do Not Call registry, mandatory breach notification, and enforcement by the PDPC.

So the counsel can say that, per the skill, Canada's federal law is built on consent while Singapore's stands out for its call registry and compulsory breach reporting. Because PIPEDA is flagged as being modernized, and the skill advises verifying current requirements with authoritative sources and gives no legal advice, she checks the current text before relying on it.